**I'm on Linux and used to clearing a word with Ctrl+Backspace, but in Claude Code it only removes one letter. I heard the backspace environment variable is just a Windows thing, so am I stuck?**

You aren't stuck, because the variable applies to macOS and Linux as well. On those two systems, Claude Code reads the control character `^H` as plain Backspace. If your terminal sends `^H` when you press Ctrl+Backspace, Claude Code sees an ordinary Backspace and erases just one character. To correct that, set the environment variable to `1`:

```
CLAUDE_CODE_BS_AS_CTRL_BACKSPACE=1
```

Windows users whose plain Backspace deletes whole words set the same variable to `0`, which may be why you heard it described as Windows-only. The `1` setting is the fix specifically when `^H` is what your terminal emits for Ctrl+Backspace.